**Study notes: memorizing the 19 Claude tracing partners**

Anthropic names 19 partner platforms that receive OpenTelemetry traces from the Claude API and the Anthropic SDK. A trace records one request from end to end, and it travels over the OpenTelemetry Protocol (OTLP). Grouping the names by first letter makes the roster easier to recall.

| Letters | Partners | Count |
| --- | --- | --- |
| A–B | Amazon CloudWatch Omni, Arize AI, Braintrust | 3 |
| D | Databricks, Datadog, Dynatrace | 3 |
| E–H | Elastic, Grafana Cloud, Honeycomb | 3 |
| L | Langfuse, LangSmith | 2 |
| M–N | Mixpanel, New Relic | 2 |
| P–R | PostHog, Pydantic Logfire, Raindrop | 3 |
| S | Sentry, Snowflake, Splunk | 3 |

Three pairs reward a closer look, because the members of each pair have related descriptions that are easy to swap.

**The control planes.** Snowflake's entry reads as an agentic control plane whose observability and governance are built in. Databricks is the unified AI control plane, and its two stated purposes are observability and evaluation. *Governance* belongs to Snowflake's description, and *evaluation* belongs to that of Databricks.

**The open platforms.** Grafana Cloud is a fully managed open observability platform. Elastic offers observability built on open source. The phrase *fully managed* identifies Grafana Cloud.

**The two that reach past AI.** Pydantic Logfire pairs AI observability with general observability and describes both as production-grade. Sentry pairs misbehaving agents with broken code and helps you debug either.

The table is a list of named partners, not a list of everything that works. A platform outside it can still receive Claude traces if it accepts OTLP.